Dispatching, in Claude Code agent view, means starting a new background session: a full Claude Code conversation that keeps running without a terminal attached. Open the view with `claude agents`, type a prompt in the input at the bottom, and press `Enter`. An image pasted into the prompt goes along with the task, which covers screenshots and diagrams. The session is named automatically, with a short label that a Haiku-class model writes from the prompt. Rename it later with `Ctrl+R`. Agent view is in research preview.